The quiz generator behind a pub-trivia service was built on the OpenAI SDK. Its owner would like to see how Claude writes questions, but she does not want to move to a different client just to find out.

Anthropic's OpenAI SDK compatibility exists for this position. It lets a developer use Claude through the OpenAI SDK surface, so the generator keeps working with the interface that it already knows instead of addressing Claude's Messages API directly.

There is a boundary to keep in mind. OpenAI SDK compatibility is one of Anthropic's libraries and integrations, which present Claude inside another framework's API surface. Nothing in that category is a general-purpose Messages API client. Should the owner decide to build on the Messages API itself, the right tool is the Anthropic client SDK for her language, such as `anthropic` on PyPI for Python or `@anthropic-ai/sdk` for TypeScript.